Comparing a local render with what is running on her GKE cluster, site reliability engineer Nadia sees a mismatch. The live sandbox template and warm pool are `v1beta1`, while her rendered file says `v1alpha1`.

This is how the cma-sandboxes Helm chart, from the Kubernetes recipe in the anthropics/anthropic-cli repository, behaves on the `gke` platform. The SandboxTemplate and SandboxWarmPool take `v1beta1` where the cluster serves it and `v1alpha1` otherwise. As a result, `helm template` writes `v1alpha1` unless it is told about the newer API version:

```sh
helm template cma oci://us-docker.pkg.dev/anthropic-public-registry/sandboxes/charts/cma-sandboxes --version <version> --namespace cma -f my-values.yaml --api-versions extensions.agents.x-k8s.io/v1beta1
```

Nadia can also take the automatic choice out of the picture by setting `gke.sandboxAPIVersion` in her values file, which names a version explicitly instead:

```yaml
gke:
  sandboxAPIVersion: v1beta1
```